**Closing the gap in a request trace**

Luis is on call for a web service, and his tracing dashboard shows each request stopping at the point where the application calls an agent. He cannot connect that span to the work done afterwards in the CLI subprocess that the Claude Agent SDK for Python starts.

Version 0.1.60 of the SDK added distributed tracing for this case. When an OpenTelemetry span is active, W3C trace context (`TRACEPARENT` and `TRACESTATE`) was propagated to the CLI subprocess, connecting SDK and CLI traces end-to-end. OpenTelemetry support is optional and comes from an extra:

```
pip install claude-agent-sdk[otel]
```

Luis upgrades to 0.1.60 or later and installs that extra. He then makes sure the SDK call happens while a span is active, because an active OpenTelemetry span is the condition for passing the trace context along.